Lucía, a market researcher, knows her company has Claude Enterprise delete content automatically after 90 days. She is puzzled: a standalone chat she last used four months ago is gone, yet an equally old chat inside her survey project is still there.

The custom retention window explains it. Retention is how long conversation content is kept before deletion, and its clock starts at different points. For a chat, it runs from the last message. For a project, it runs from the last update. For a chat kept inside a project, the project's window applies instead of the chat's. Lucía updated the survey project last week, so the chat inside it remains, whereas the standalone chat passed 90 days since its final message and was deleted.